Claude Tag, Anthropic's product that puts Claude in shared team channels, has Claude act as itself. In a channel where it is active, Claude holds its own account in each system it touches. It posts in Slack as the Claude app, opens pull requests as the Claude GitHub App, and queries a data warehouse under a service account provisioned by an admin. Anthropic says that because no personal user credentials are in play, a shared channel can never become a side door into someone's private documents.